**Worked example: sorting Admin API keys by workspace on Claude API version `2026-10-21`**

A Python script lists API keys through the Admin API and labels each one. Below, `key` is one API key from the response, parsed into a dict. The `2023-06-01` logic was:

```python
def label(key):
    if key["workspace_id"] is None:
        return "default"
    return key["workspace_id"]
```

Under `2023-06-01`, `workspace_id` is `null` in two cases: a key scoped to the default workspace and a key scoped to the organization. The function mislabels the second kind. Under `2026-10-21`, the field is gone from list, retrieve and update responses, and `scope` replaces it.

**Step 1.** Find the Default Workspace's ID. Call List Workspaces with `include_default=true` and pick the workspace named `"Default"`.

**Step 2.** Read `scope`. A workspace-scoped key has its workspace's real ID in `scope.workspace_id`, even when that workspace is the default one. An organization-scoped key has `{"type": "organization"}` and no `workspace_id`.

```python
def label(key, default_workspace_id):
    scope = key["scope"]
    if scope.get("type") == "organization":
        return "organization"
    if scope["workspace_id"] == default_workspace_id:
        return "default"
    return scope["workspace_id"]
```

**Step 3.** Leave the request as it is. The `workspace_id` filter on the API key list endpoint did not change. Rate limits follow the same pattern: if the script also lists organization or workspace rate limits, or sets a workspace's limits, it reads `group.type` from the response in place of `group_type`, while the `group_type` query parameter on the list endpoints keeps working.

**Step 4.** Ship the fix together with the SDK upgrade. Older SDK and CLI releases sent `2023-06-01` on every request, and the new major versions send `2026-10-21`, from their Amazon Bedrock and Google Cloud clients too. The old field names are absent from the new SDK types and from the CLI's output.